Forced tool use is the Claude API term for a `tool_choice` that obliges Claude to call a tool: `{"type": "any"}` for at least one tool, or `{"type": "tool", "name": ...}` for a particular one. Both values remain part of the API, and Claude Fable 5 and Claude Opus 5 accept them. The 400 that these values cause is a restriction of certain models, namely Claude Fable 5.1 and 5.2, Claude Mythos 5.1 and 5.2, Claude Opus 5.5 and 5.6, and Claude Sonnet 5.5 and 5.6.